A consultant setting up Claude Desktop on 3P for a shipping client has chosen Workforce Identity, so that employees reach Vertex AI with their company login. He now needs to tell the app which login system to send them to, and what he must supply at minimum.

That description goes in `inferenceVertexWorkforceOidc` ("Workforce Identity IdP (OIDC)"), an object available since version 1.10628.0. It defines the organization's OpenID Connect identity provider. Users sign in there, and the app exchanges their ID token at GCP STS. Of its nine attributes, only `clientId` is marked required: the OAuth client ID of the desktop app registration (public client, PKCE). He also sets `issuer`, or the authorization and token URLs instead.

```json
{
  "inferenceVertexWorkforceOidc": {
    "clientId": "<client ID>",
    "issuer": "https://idp.example.com"
  }
}
```

Bootstrap-delivered values need user approval unless machine-scoped device management set the server's address; `trustBootstrapDelivery` overrides that.